Dele is writing an internal admin form for relabeling the buckets that his company has connected to Claude. His validation rejects any identifier that doesn't begin with `estrg_`, and a team working through Claude Platform on AWS reports that the form refuses theirs.

The rule is too strict. The form calls the Claude API's beta Update External Storage endpoint, which renames External Storage, a bucket in the organization's own cloud account. Its path parameter `external_storage_id` is the External Storage ID, which normally starts with `estrg_`, as in `estrg_01SDCCSbTxrXDpWc1phhtcfK`. One exception applies: through Claude Platform on AWS, storage whose `provider_config.type` is `aws` has its bucket ARN as its ID instead, in the form `arn:<partition>:s3:::<bucket_name>`.

Dele's form should accept both shapes: the `estrg_` ID in general, and the bucket ARN for `aws` storage reached through Claude Platform on AWS.